**Surely tool definitions are tiny compared with the conversation. Is their token footprint really worth optimizing?**

They add up faster than you'd expect. A typical multiserver setup with GitHub, Slack, Sentry, Grafana and Splunk can consume about 55k tokens in definitions alone, before Claude does any work on the task.

Claude Platform's tool search tool typically cuts that overhead by over 85 percent. The saving comes from how little one request uses: Claude searches the catalog and loads only the 3–5 tools it needs, while the other deferred definitions stay out of the context window. Treat both figures as typical values, not guarantees for every catalog. Tool search is available on Claude 4.5 and later models, and tools are deferred with `defer_loading: true`.